Nothing in the new Kubernetes cluster of a stamp-auction site answers MCP requests yet. The operator wants a stand-in to prove that Claude can get through.

For MCP tunnels on Claude Platform (research preview, access by request), a minimal sample called `hello-mcp` fills the gap before installing the Anthropic Helm chart. He creates the namespace, then applies a ConfigMap, a single-replica Deployment and a Service on port 9000:

```bash
kubectl create namespace mcp-tunnel --dry-run=client -o yaml | kubectl apply -f -
kubectl -n mcp-tunnel apply -f - <<'EOF'
apiVersion: v1
kind: ConfigMap
metadata:
  name: hello-mcp-src
data:
  hello_server.py: |
    from mcp.server import MCPServer

    mcp = MCPServer("hello-server")


    @mcp.tool()
    def hello(name: str = "world") -> str:
        """Say hello to someone."""
        return f"Hello, {name}!"


    if __name__ == "__main__":
        mcp.run(transport="streamable-http", host="0.0.0.0", port=9000, stateless_http=True)
---
apiVersion: apps/v1
kind: Deployment
metadata:
  name: hello-mcp
spec:
  replicas: 1
  selector:
    matchLabels: { app: hello-mcp }
  template:
    metadata:
      labels: { app: hello-mcp }
    spec:
      containers:
        - name: hello-mcp
          image: python:3.13-slim
          command: ["sh", "-c", "pip install --quiet mcp && python /app/hello_server.py"]
          volumeMounts:
            - { name: src, mountPath: /app }
          ports:
            - { containerPort: 9000 }
      volumes:
        - name: src
          configMap: { name: hello-mcp-src }
---
apiVersion: v1
kind: Service
metadata:
  name: hello-mcp
spec:
  selector: { app: hello-mcp }
  ports:
    - { port: 9000, targetPort: 9000 }
EOF
```

In the chart's `values.yaml`, he points a route named `echo` at that Service:

```yaml
gateway:
  config:
    routes:
      echo: http://hello-mcp:9000
```